# Worked example: bringing BigQuery into a Claude Tag channel

Priya administers Claude Tag and already has a JSON key for a Google Cloud service account that was granted access to a dataset named `sales`. She wants Claude to answer questions about that data in a team channel.

She opens **Organization settings > Claude Tag > Claude's connectors**, clicks **Add**, and selects **BigQuery**. She pastes the entire JSON key file from Google Cloud Console into the field labeled **Claude's service account key (JSON)** and clicks **Connect**, which saves the connector. As the first BigQuery credential added from this tab, it is now on in every workspace and channel, which is the reach she chose beforehand.

Next she goes to the **Skills and plugins** tab of the Claude Tag admin settings and adds a plugin that covers BigQuery. The connector alone lets Claude reach the API, but without the plugin Claude would have to work out the request shape by itself.

To test the setup, she starts a new thread in the team channel:

```text
@Claude what can you access from this channel?
```

BigQuery is in the list, which shows the connector is live. She follows with a real query on the granted dataset:

```text
@Claude how many rows are in sales.orders?
```

A row count confirms that queries run.

Her colleague Marco is working in a thread that began before the connector was added. New threads pick up the connector on their own, but an existing thread does not, so Marco asks Claude to use BigQuery by name and continues in the same thread.